**My understanding is that the "customer-owned storage" control for Google-managed projects is a bucket I own, set region by region, and that it also applies when a user profile lacks its own bucket. Do I have that right?**

You do. In the Claude API's beta Data Controls API for Google-managed projects, the customer-owned storage control is your Cloud Storage bucket that is set for each region. It covers the project's requests that name no user profile, and also requests naming a user profile that has no bucket of its own for the project. The type is `BetaGoogleManagedProjectStorageControl`, and it is either `BetaGoogleManagedProjectStorageDisabled` or `BetaGoogleManagedProjectStorageEnabled`.